The URL `vscode://anthropic.claude-code/open` opens a Claude Code tab in the focused VS Code window, and each platform has its own shell command for launching it. macOS uses `open`, Linux uses `xdg-open`, Windows PowerShell uses `Start-Process`, and Windows CMD uses `start` with an empty string before the URL.

macOS:

```bash
open "vscode://anthropic.claude-code/open"
```

Linux:

```bash
xdg-open "vscode://anthropic.claude-code/open"
```

Windows PowerShell:

```powershell
Start-Process "vscode://anthropic.claude-code/open"
```

Windows CMD:

```cmd
start "" "vscode://anthropic.claude-code/open"
```